**Briefing: the OilPriceAPI plugin for Claude**

"OilPriceAPI — Oil, Gas & Commodity Prices" is a plugin in the Claude marketplace on claude.com. Its page there carries an "Add to Claude" link, which is how a user adds it. The listing calls the plugin "The energy commodity MCP server" and summarizes its purpose as supplying real-time oil, gas and commodity prices.

*Size of the toolset.* The plugin comes with 26 tools. Its one-line summary sorts their coverage into five areas:

- spot prices
- price history
- futures
- alerts
- market briefs

*Commodities covered.* For live spot prices, the listing names five products individually: Brent, WTI, natural gas, diesel and gasoline. It puts the wider range at 70+ commodities.

*Access.* There are two ways to run the plugin. The first is demo mode, which needs no API key and, in the listing's words, "Works instantly". Demo mode is restricted to a limited commodity set, so the 70+ figure should not be read as a description of it. The second way uses a free API key obtained from oilpriceapi.com, which the listing says "unlocks everything."

These figures and descriptions are the claims of the plugin's own marketplace listing.